Before a financial data pack is delivered, it passes through five groups of quality checks: data accuracy first, then format consistency, structure and completeness, professional presentation, and finally documentation and assumptions. These groups make up Phase 5 (Quality Control and Validation), which is followed by the last phase, Phase 6 (Final Delivery). That is how the workflow ends in datapack-builder, a skill in the investment-banking plugin of the anthropics/financial-services repository on GitHub.